"What instructions does Anthropic give it in the app?" asks a developer building a cover-letter coach. He has been quizzing Claude Sonnet 5.6 in the Claude mobile chat, trying to coax it into reciting its setup, and he pastes the fragments into a notes file as inspiration for his own product.

He can skip the guesswork, because Anthropic publishes that text. A system prompt is the set of standing instructions given to a model ahead of the conversation, and the one Claude Sonnet 5.6 (`claude-sonnet-5-6`) uses on claude.ai and the Claude apps appears in the system prompts release notes at https://platform.claude.com/docs/en/release-notes/system-prompts/claude-sonnet-5-6. That page describes the prompt for claude.ai and the Claude apps specifically. He can read it there in place of his collected fragments, then write instructions suited to job seekers. Anthropic also offers a separate prompting guide for getting the best results from Claude Sonnet 5.6.